An analyst who wants a valuation that captures current market sentiment can look at how similar publicly traded companies are priced relative to one another. The work runs from picking comparable companies and collecting their financials, through calculating multiples (ratios such as enterprise value to earnings) and analyzing and selecting among them, to applying them to the target and choosing the multiple that fits. Anthropic's equity-research plugin, in the anthropics/financial-services repository on GitHub, describes these six steps in the valuation-methodologies reference of its initiating-coverage skill, under the name trading comparables, shortened to trading comps.